Project-only aliases and functions go missing in sandboxed Claude Code sessions on macOS and Linux because, since version 2.1.349, shell startup files are run in an empty folder. Claude Desktop loses such variables too, and the `env` entry in settings is the place to define them. The same release added a check for shells that read a file such as `.zshenv` on every command. There, a variable-setting Bash command bound for outside the sandbox needs approval first, or gets refused under `claude -p`.